When an executor model consults the advisor model repeatedly in one conversation through the Claude API's beta advisor tool, the transcript that the advisor reads can be cached between those calls. This advisor-side prompt caching is switched on in the tool definition of the Messages API request, by adding a `caching` object. The JSON definition below uses Claude Opus 5.6 as the advisor:

```json
{"type": "advisor_20260301", "name": "advisor", "model": "claude-opus-5-6", "caching": {"type": "ephemeral", "ttl": "5m"}}
```